**How to turn a Claude API citation into a link (Python, plain-text documents)**

These steps assume your request enabled citations, the Claude API feature that attaches document quotes to Claude's answer, on a plain-text returns policy.

1. Go through the answer's text blocks in order. The API splits the answer into pieces, and only pieces that draw on the document include a `citations` list:

```python
[
    {"type": "text", "text": "Yes. "},
    {
        "type": "text",
        "text": "You can return an opened blender within 15 days",
        "citations": [
            {
                "type": "char_location",
                "cited_text": "Opened blenders can be returned within 15 days. ",
                "document_index": 0,
                "document_title": "Returns policy",
                "start_char_index": 47,
                "end_char_index": 95,
            }
        ],
    },
    {"type": "text", "text": "."},
]
```

2. Display blocks without citations, like the first and last here, as ordinary text.

3. Read each citation's fields. The type for plain text is `char_location`. The quote is in `cited_text`, while `document_index` and `document_title` identify the document it came from.

4. Locate the quote. Both `start_char_index` and `end_char_index` count characters from the beginning of the document, starting at 0. The end value marks the first character after the quote, so this quote occupies characters 47 through 94, and the Python slice `returns_policy[47:95]` on the policy string covers it.

5. Choose the link's destination yourself. A document citation contains no web address, so your app determines what opens. One option is a small link beside Claude's words that opens the returns policy at the quoted sentence, found with the start and end numbers.